**Agent Proxy is up. How do I tell my Claude Code self-hosted runners where it is?**

Start by allowing the hosts that sessions need, in a Claude Tag bundle that applies to those sessions. Do this before any runner gets the address.

Next, give every runner and orchestrator `https://<proxy-host>:8443` through the `--agent-proxy-url` flag. The `SELF_HOSTED_RUNNER_AGENT_PROXY_URL` environment variable works in place of the flag.

An orchestrator, which starts on-demand runners, adds a step. Its `spawn-runner` hook gets the address in `SELF_HOSTED_RUNNER_AGENT_PROXY_URL`, and your hook must set that address on each runner it launches. The self-hosted Agent Proxy is in public beta.